After an update, a backend engineer's Claude Code requests through his company's proxy begin failing with a 401. He authenticates with `ANTHROPIC_AUTH_TOKEN` and points Claude Code at the proxy with a custom `ANTHROPIC_BASE_URL`.

That combination is the one that Claude Code 2.1.353 changed. On requests that use `ANTHROPIC_AUTH_TOKEN` with a custom `ANTHROPIC_BASE_URL`, the `x-api-key` header is now set only by one of three things:

- `ANTHROPIC_API_KEY`
- `apiKeyHelper`
- a custom header

If he has configured none of these, nothing sets `x-api-key` on his requests. The Claude Code changelog advises anyone whose proxy answers 401 to set one of the three.